The scalar fields of a Claude Managed Agents agent are `model`, `system`, `name` and `description`. In an update (`POST /v1/agents/{id}`), a supplied scalar field replaces the stored value, and any field left out of the request is preserved. Two of the four, `system` and `description`, can be cleared by sending `null`. The other two, `model` and `name`, cannot be cleared.

An update body that clears only the description:

```json
{"description": null}
```